# Worked example: tracing one self-hosted Claude Code session

A developer starts a Claude Code cloud session on claude.ai to fix a failing build and picks the team's self-hosted environment. Self-hosted environments are in public beta on Team and Enterprise plans and off by default. The team's runners, the programs that execute sessions, send model requests to Amazon Bedrock. They also use a self-hosted Agent Proxy, which adds saved credentials to sessions' requests, is in public beta, and needs Claude Tag.

1. **Queueing happens at Anthropic.** Self-hosting moves session execution into the team's network, while orchestration, queueing and the claude.ai interface remain on Anthropic's infrastructure. The team's optional orchestrator, which starts runners, polls Anthropic directly.
2. **The work happens on the team's machines.** The repository checkout, build artifacts, secrets and every file the session edits stay there.
3. **Model requests go to the team's Bedrock account.** The conversation nevertheless reaches `api.anthropic.com` in the session's event stream, as it would with Google Cloud's Agent Platform. Prompts, responses and tool results are all part of it.
4. **The session calls a package registry.** The Agent Proxy checks the request with Anthropic and, if it's allowed, forwards it to the registry. API calls are forwarded to Anthropic.
5. **Anthropic receives the proxy's checks**, along with any GitHub traffic the proxy relays. Secrets that a session sends can be included, such as cookies, API keys in headers and query-string tokens, so the statement about secrets in step 2 has this exception.
6. **The developer resumes later** from another supported surface, which is possible because Anthropic stores the session transcript.